**Q: Which specific error codes can the Claude API return when adding a member to an RBAC group?**

Add RBAC Group Member (`POST /v1/organizations/rbac_groups/{rbac_group_id}/members`) has three endpoint-specific codes:

- `rbac_group_grants_owner_access`, with HTTP status 400
- `rbac_group_owner_access_unconfirmed`, with HTTP status 400
- `sandbox_egress_restricted`, with HTTP status 403

Each appears as the value of `error.details.error_code` in the response body. Because two of them share status 400, the status alone won't tell them apart, so check the code. These three aren't the only possible failures: the call can also return the general HTTP errors. The endpoint belongs to the RBAC Groups API, which is for Claude Enterprise organizations only.